`judge_usage` records the usage of a judge, the model that grades outputs in a model-graded eval, and `judge_model` names that judge. Both belong on `results.jsonl` rows in the `/claude-api build-eval` workflow whenever a model does the grading of a Claude app. The derived `cost_usd` combines two terms: `model` × `usage` for the app, plus `judge_model` × `judge_usage` when those fields are present. Without them, as much as half of the true cost can go unseen.